"Claude says it will open the page, and then nothing loads." That was the bug report from a developer making a pharmacy stock checker, who had added `browser_toolset_20260801` to a Claude API request and assumed a browser would start somewhere in Anthropic's cloud.

The browser use tool doesn't work that way. Nothing runs on Anthropic's side. Claude issues calls to member tools (the individual actions in the toolset, such as `navigate` or `read_page`), and the developer's application runs each one against its own browser automation.

The missing piece is the executor: the part of the application that drives the browser and produces the tool results. The stock checker needs an executor that takes each `tool_use` block from the response, performs it in the browser, and produces a `tool_result`, which the application sends back in its next request. The Python and TypeScript SDKs offer a browser toolset class, in beta, as a starting point.